Finding out which Artifacts belong to the organizations under a parent organization takes a GET request to `/v1/compliance/apps/code/artifacts` in Anthropic's Compliance API. The word Artifact covers a page or site from a Claude product as well as a document of a built-in type such as Claude Docs, Slides or Design. Anthropic names this endpoint List Code Artifacts.